Someone at a climbing-gym chain mistyped one line while bringing up a second server for redundancy. The original server that links Claude to the class schedule is configured correctly, and the on-call developer is about to redo the whole installation from it.

That would be more than the fix calls for. In a Docker Compose install of a Claude Enterprise MCP tunnel with a server certificate that the setup component issues, a wrong value on only an added host means skipping both the removal of the stored domain and the setup run. On the added host, she corrects `TUNNEL_DOMAIN` or `TUNNEL_ID` in `.env`. If the ID is new, she also stores a connect token there in `data/connect-token`. She then copies the first host's certificate to that host only, which applies the change. Research preview tunnels need release 3.0.0 or later for this.